**Q: Claude Code finds the JSON wherever it appears in my hook's output, right? A line of text before it shouldn't matter.**

It does matter. Unless the hook is async, Claude Code treats output that doesn't start with `{` as plain text, and JSON that follows other text is ignored. Take this stdout:

```text
Shell ready on arm64
{"decision": "block", "reason": "Not allowed"}
```

The first line makes the whole thing plain text, so the block decision never takes effect. You get no hint in the transcript either: since the hook exited 0, no error is shown. The usual origin of such a leading line is an unconditional `echo` in a shell profile.